# Worked example: looking up an MCP tunnel with curl on the deprecated Admin API

An administrator maintains an existing script and wants the domain of a known MCP tunnel. The script uses Get Tunnel on Anthropic's Admin API, a deprecated beta endpoint that will be removed after a migration window. New integrations should use `/v1/tunnels` on the Claude API.

The tunnel's ID is stored in `TUNNEL_ID` and the credential in `ANTHROPIC_API_KEY`:

```bash
curl https://api.anthropic.com/v1/organizations/tunnels/$TUNNEL_ID \
    -H 'anthropic-version: 2026-10-21' \
    -H 'anthropic-beta: mcp-tunnels-2026-05-19' \
    -H "Authorization: Bearer $ANTHROPIC_API_KEY"
```

`$TUNNEL_ID` fills `tunnel_id`, the endpoint's only path parameter, which is a string. The `anthropic-version` header is an optional string, set here to `2026-10-21`. The `anthropic-beta` header is typed as an array of `AnthropicBeta` values, and this call passes one of them. The last header presents the credential as a bearer token.

An example 200 response reads:

```json
{
  "id": "tnl_01Hx9Kp2RtQvMn3sWbYdLcF8",
  "archived_at": "2024-11-01T23:59:27.427722Z",
  "created_at": "2024-10-30T23:58:27.427722Z",
  "display_name": "Production",
  "domain": "a1b2c3d4.tunnel.anthropic.com",
  "type": "tunnel",
  "workspace_id": "wrkspc_01AbCdEfGhJkLmNpQrStUvWx"
}
```

The administrator's answer is in `domain`, which holds `a1b2c3d4.tunnel.anthropic.com`. The rest of the body identifies the record: its `type` is `"tunnel"`, its `id` is `tnl_01Hx9Kp2RtQvMn3sWbYdLcF8`, and its `display_name` is `"Production"`. The `workspace_id` field contains `wrkspc_01AbCdEfGhJkLmNpQrStUvWx`, and `created_at` gives the timestamp `2024-10-30T23:58:27.427722Z`.